**Q: Which latency tricks are basically free to leave on for a Claude API agent?**

For its example agent, the Claude Cookbook's latency optimization guide (November 2, 2026) kept four "clear wins" on:

- Prompt caching, which stops the API from reprocessing the same prompt prefix on each call.
- Streaming, plus something on screen while the model thinks.
- A turn cap, a last-call message and a timeout.
- Structured answers, where responses go through an answer tool with fixed fields.

Prompt caching earned its place on cost. On that agent's eval it cut cost by 85% with no impact on latency or accuracy. That figure describes one workload, so measure your own agent before expecting the same saving.